Dev runs the product side of a furniture retailer's support app, built on Claude through Amazon Bedrock. His engineer proposes letting the model work through each problem at length before replying, and Dev wants to know what that will do to the bill and to how long customers wait.

The proposal is extended thinking, a Claude feature that gives the model time to reason before generating its final response. It has one clear benefit and two clear costs. Accuracy on complex tasks gets better. Cost goes up, because every thinking token is paid for. Latency goes up as well, because thinking takes time.

Dev can settle the question with the team's evaluations. If the prompt is already optimized and accuracy on the complicated cases still falls short, extended thinking is worth considering, and the evaluations will show whether the better answers earn the added cost and delay.